**Q: I'm new to connectors and not an admin. How do I sign my own Benchling account into Claude?**

As an individual Claude user, open Settings > Connectors, click "Connect", and follow the instructions to authenticate with your Benchling account. Note that this is the regular Settings page. Admin settings > Connectors is where Organization Owners on Team and Enterprise plans add the Benchling connector for their team. The integration is open to Benchling customers whose tenant has Benchling AI (Deep Research) and remote MCP (Model Context Protocol) enabled and who have V3 API access, including the AI Agents endpoint.